**Every audit event from our Claude apps gateway shows the same IP, and developers keep hitting the sign-in limit together. What did we miss?**

Those symptoms match a load balancer that the gateway hasn't been told to trust. When the load balancer appends each client's address to the `X-Forwarded-For` header, you have to list the load balancer's source ranges in `listen.trusted_proxies` in the gateway config.

Until those ranges are listed, three things go wrong. All developers share a single per-IP sign-in limit. The gateway evaluates your `access_control` lists against the load balancer's IP address. Audit events record that same load balancer IP in place of the client's address.